A product manager sees that a proposal to retire an MCP feature her app relies on has just been approved. She marks a date one year from today as the deadline, and starts counting from the wrong day.

SEP-2596 (created 2026-04-17, Final) calls this period the minimum deprecation window: the number of months, at least twelve, that a Model Context Protocol feature MUST remain Deprecated before it becomes eligible for removal. Each deprecation SEP states its own window. The count begins when the specification revision that first marks the feature Deprecated is released, and not when the SEP reaches Final.

One exception exists. For an active security risk with no in-place mitigation, Core Maintainers MAY approve a shorter window, which must still give at least ninety days. SEP-2596 is a historical record, so she should confirm against the current specification.